**The jq filter for `type == "fallback"` in a Claude response**

`select(.type == "fallback")` picks the switch points out of the `content` array of a Claude Messages API response to a request that used the beta `fallbacks` parameter. Every model that ran and declined during the turn leaves one such block, with `from.model` naming the decliner and `to.model` naming the model that continued. On a sticky turn the filter prints nothing, because sticky turns carry no `fallback` block.

```bash
echo "$response" | jq -r '.content[] | select(.type == "fallback") | "\(.from.model) declined; \(.to.model) continued"'
```